**Preflight checklist: before the first IP allowlist replacement**

Work through these items before a script first sends `POST /v1/organizations/ip_allowlist`, the beta Claude Admin API call that replaces an organization's list of permitted address ranges.

- [ ] **Is there a way back in?** Read the list and look at `enforcement`. A value of `{ "type": "disabled" }` means the allowlist is off. When it is on, `type` is `enabled` and an `admin_access` object appears, for example `{ "type": "any_address" }`. Use `admin_access` to confirm a route back before writing anything.
- [ ] **Is the calling machine on the list?** While the allowlist is on, API calls must come from a listed address. An IPv4 range such as `203.0.113.0/24` doesn't cover IPv6 traffic, which needs a range of its own such as `2001:db8::/48`.
- [ ] **Will the intended credential be sent?** The SDK and the `ant` CLI read a token from `ANTHROPIC_AUTH_TOKEN` or a key from `ANTHROPIC_API_KEY`, and the key wins when both exist. A Claude Console organization replaces the list with an access token, so unset `ANTHROPIC_API_KEY` there.
- [ ] **Has the new list been compared with the current one?** The API's only check is that the sender's own address stays on the list, and it makes that check only while the allowlist is on. Everything else that is left out gets removed.
- [ ] **Could a removal be permanent?** A range that is over the allowlist limits can't be added again once it has been dropped.
- [ ] **Does the change swap out a range that carries traffic today?** If so, stop. The ordinary read-then-replace steps don't fit that case. Follow the allowlist's procedure for moving traffic to a new range.